A genealogy-search startup uses Claude Models on Google Cloud (Anthropic managed) across several Google Cloud projects. Its engineering manager has to name one person to fetch the setup file and hook up a company bucket for safety data, and the instructions call for an "Organization Admin."

For customer-owned storage in Enterprise Frontier Safeguards (beta), which keeps a workspace's Sealed Safety Data in a Google Cloud Storage bucket that the customer owns, the Organization Admin in the Claude Console gets the setup file and connects the bucket. On Claude Models on Google Cloud (Anthropic managed), that means someone who holds `roles/claude.admin`. The project matters: the role must be on the Google Cloud project whose organization will use this bucket. The manager should identify that project first, then choose a person with `roles/claude.admin` on it.